**I'm defining a type for the Claude-generated file metadata response. What fields come back, and which ones do I need to make nullable?**

The Claude Compliance API endpoint `GET /v1/compliance/apps/chats/generated-files/{claude_gen_file_id}` returns seven fields. Two are always strings: `id` and `filename`. The remaining five can be null: `claude_chat_id`, `created_at`, `md5`, `mime_type` and `size_bytes`. Of those five, `size_bytes` is a number when present and the others are strings. A 200 response has this shape, shown with placeholder values:

```json
{
  "id": "id",
  "claude_chat_id": "claude_chat_id",
  "created_at": "2019-12-27T18:11:19.117Z",
  "filename": "filename",
  "md5": "md5",
  "mime_type": "mime_type",
  "size_bytes": 0
}
```